A new buyer lays three offers side by side and finds the lowest number in seconds. Her mentor asks what the cheapest vendor left unsaid, and she realizes she cannot tell by looking.

The claude-for-manufacturing plugin's supplier-bid contract was written for that blind spot. It states that `fields_missing`, the required list of every mandated field a supplier did not supply, is the reason the contract exists. A buyer reading three bids sees three prices. What the buyer cannot see is that one bid never stated a lead time, a minimum order or whether it accepts the right of access.

The method is fixed as well. The list is computed at ingest, when the `supplier-quote-request` skill takes in a returned bid, "by checking every mandated field, not by noticing what stands out." Each omitted field is then listed by name on that bid's record.